A tester is helping upgrade an application to a newer runtime. Some of its tests were already failing before anyone touched it, and he worries the upgraded module will be marked as a regression because of those old failures.

The live progress pane of Claude Code's code-modernization plugin (early access) does not count them that way. In an uplift, a move within the same technology stack, the pane sets each module against the baseline, which is what the tests did on the old runtime. The label "matches baseline" means that every test that passed there still passes and none is missing. The label "worse than baseline" means the module has more failures than it had. Failures the baseline already had are not called worse, so the tester's old failing tests do not earn that label.